**Reporting correctness bugs and posting them to a GitHub PR**

On May 21, 2026, Claude Code 2.1.147 offered a command that looked for correctness bugs at an effort level the user picked, such as `high`. Adding `--comment` turned its findings into inline comments on a GitHub pull request. The command had formerly been `/simplify`, whose cleanup-and-fix behavior that version dropped, and its new name was `/code-review`.